The `/model` picker in Claude Code gives no separate row to a gateway-discovered ID that matches a row it already has. A match means the ID is exactly the same as an existing row's ID, the two IDs are spellings of the same Fable version, or the explicit ID names the model that a built-in alias currently resolves to. In the alias case only the alias row appears. While `sonnet` resolves to `claude-sonnet-5-5`, a discovered `claude-sonnet-5-5` collapses into the `sonnet` row, and `claude-sonnet-5` keeps its own row.